**Code review: a Python filter for the quick first pass of a Claude latency sweep**

The quick first pass screens Claude API configurations (model, effort level and thinking setting) on a subset of eval tasks. This draft, which uses the project's own record fields, picks the entrants and the survivors.

```python
entrants = sorted(configs, key=lambda c: c.list_price)[:slots]

def survives(c, others):
    if c.quality < bar:
        return False
    if any(o.seconds < c.seconds for o in others):
        return False
    return c.main_model_cost <= cost_limit
```

**The sort.** List price must not decide what waits. When slots are short, postpone the configurations with the highest measured cost and seconds per task, and keep each model in at its default settings so that no model disappears entirely.

**The quality test.** Only clear losers are dropped. A configuration has to be under the bar by more than the margin fixed beforehand in the decision rules.

**The speed test.** As written, everything but the fastest is eliminated. Dropping requires being slower than another configuration by more than the noise (the gap between two side-by-side baseline runs) while offering no better quality and no lower cost.

**The cost field.** This workload runs subagents, and the cost limit per task applies to the whole configuration, so their cost counts. Their model and effort also need a separate axis, searched the same way as the main model's.

**The cost test.** Only an overshoot larger than the noise earns the mark "above your cost limit" and loses the full pass.

**Missing step.** Survivors get the full eval. Then carry forward the best within the cost limit, the best at no more than today's cost where that is another configuration, and everything tied with either.